# When a Claude Desktop setting is documented later than it shipped

The release that adds a managed configuration key to Claude Desktop's configuration reference is not always the first release that reads it. An administrator with a mixed fleet needs both dates.

The artifact keys are one case. Four Beta keys joined the reference in v7.37095.0 (2026-11-24): the booleans `artifactsEnabled` (Allow Artifacts), `artifactsDesignEnabled` (Allow Design) and `artifactsSlidesEnabled` (Allow Slides), and the string array `artifactsDesignSystemPlugins` (Design systems). The three booleans had been read since 4.16336.0, and the array since 5.11492.0. For non-MDM users or Bootstrap, the same settings are written as JSON in this shape:

```json
{
  "artifacts": {
    "enabled": "<boolean>",
    "designSystemPlugins": ["<string>"],
    "design": {
      "enabled": "<boolean>"
    },
    "slides": {
      "enabled": "<boolean>"
    }
  }
}
```

A second case shows that an older build can read a setting and still behave differently. `replacesBuiltinTools` entered the reference in v18.19841.1 (2026-12-01) as a setting on a local or remote entry of `managedMcpServers`. It makes web fetch get every page through a tool of that MCP server, and the server decides what it reaches. The setting works in versions from 6.28899.6. In 6.28899.2 it does nothing except turn web fetch off, so a device on that build loses web fetch rather than having it go through the server. The version is not the only way to lose the feature: `replacesBuiltinTools` belongs on one server only, and setting it on more than one also turns web fetch off.